**Change review: a team-wide caching proxy for transparency log traffic**

*Proposal.* Three internal jobs read the same Access Transparency transparency log, the beta append-only signed record of access events that eligible customers read through Anthropic's Compliance API. The proposal routes all three through one caching proxy in front of `https://api.anthropic.com/v1/compliance/transparency_log/` to cut repeated downloads.

*Decision.* Rejected. A shared cache must not be placed in front of these endpoints. Only the client that made a request may cache the response: every `Cache-Control` value includes `private`, and responses carry `Vary: x-api-key`.

*What each job may do instead.* The headers split responses into two groups.

| Response | `Cache-Control` |
| --- | --- |
| Full tiles (Merkle hashes) and full entry bundles (leaf bytes) | `private, max-age=604800, immutable` |
| Everything else: checkpoints, proofs, keys, partial tiles, errors | `private, no-store` |

A full tile or full entry bundle never changes, so each job can keep its own copy and skip the repeat download. A partial tile does not get that treatment.

*The most harmful case.* A checkpoint is the signed statement of the log's size and root hash, and it must be fetched fresh each time:

```bash
curl --fail-with-body -sS \
  "https://api.anthropic.com/v1/compliance/transparency_log/checkpoint" \
  -H "x-api-key: $ANTHROPIC_COMPLIANCE_ACCESS_KEY" \
  -H "anthropic-version: 2026-10-21"
```

If the proxy replayed an older response, the jobs would see an outdated tree size, and events that were served recently would appear to fall outside the log.

*A note on keys.* A job that wants fewer calls to `GET /v1/compliance/transparency_log/keys` may hold the verifier key set locally in place of fetching it on every run. It then has to read the endpoint again when a signature names a `key_hash`, the 4-byte key selector, that it does not hold.